**Layout question: in a prompt meant to keep Claude from making things up, where does the document go and where do the checking instructions go?**

Anthropic's example prompts for reducing hallucinations (false or context-contradicting output) share one layout. A short statement of the task comes first. The material follows, as a template variable inside XML-style tags such as `<report>`, `<policy>` or `<documents>`. The instructions about uncertainty, quote extraction or claim checking come after the closing tag:

```text
As our M&A advisor, analyze this report on the potential acquisition of AcmeCo by ExampleCorp.

<report>
{{REPORT}}
</report>

Focus on financial projections, integration risks, and regulatory hurdles. If you're unsure about any aspect or if the report lacks necessary information, say "I don't have enough information to confidently assess this."
```

`{{REPORT}}` is the placeholder for your text. The policy and press release examples use `{{POLICY}}` and `{{DOCUMENTS}}` the same way.